A librarian named Tomás remembers that someone wrote about the summer reading budget, but his lookup comes back empty even though the phrase sits in the middle of a page. The explanation is in how the Notion API's `POST /search` endpoint works. According to the notion-api skill in anthropics/claude-tag-plugins, it matches titles only, so words inside a page's body are not found. Tomás can search for a word from the title instead, or omit `query` altogether, which lists all accessible objects. The request body has this shape:

```
{query, filter:{property:"object", value:"page"|"data_source"}, sort:{direction, timestamp:"last_edited_time"}, start_cursor, page_size}
```

Setting the filter's `value` to `"page"` or `"data_source"` narrows the results to one kind of object, and `sort` orders them by `last_edited_time`.